The monday CRM plugin, according to its Claude marketplace listing, can audit board health, clean up messy data in bulk, and turn meeting notes into deal updates. Two of these tasks concern the condition of boards and data in monday, while the third takes meeting notes as input and produces deal updates. Users run the plugin in plain language.